An engineering team has built an internal on-call dashboard and wants staff to log in with their Claude accounts. Nobody outside the company will use it, and the team would rather not wait for an approval before next week's rotation.

Sign in with Claude (in beta) covers this case. An OAuth app that only members of your own Claude Console organization sign in to needs no review to go live. On the app's **Settings** tab, find **Who can link**, select your organization, and save. The status then reads **Active**, and nobody outside the organization can sign in.

Members can also keep signing in while a change to the app is under review. One caution applies if the dashboard ever gains outside users: opening the app to other people later can stop members from signing in until Anthropic approves it.